A startup tore down a test deployment of its log-analysis agents, uninstalled everything, and later found the disks still in its cloud account with the agents' files on them.

The storage class explains it. Self-hosted Claude Managed Agents on Kubernetes gives each session a volume for `/workspace`, 10 GiB by the chart's defaults. If the storage class's reclaim policy is `Retain`, a volume's disk and its files outlast any deletion, even an uninstall.

This covers every route that frees a volume: archiving the session, deleting it, cleanup through `dispatcher.retentionDays`, and removing by hand the Kubernetes object that owns the volume. A team that counts on those steps to remove files or recover disk space should check the reclaim policy of the storage class behind its session volumes, since under `Retain` the disks remain afterward.